**I trimmed my sandbox allowlist down to just `api.anthropic.com`. Surely nothing can leak through the Claude API host itself?**

Data can leave that way. Code running in a self-hosted Claude Managed Agents (beta) sandbox can call the API with a Developer API key of its own. With that key it can use features that contact other servers, such as the MCP connector, and so send data out through `api.anthropic.com`.

The `cma-sandboxes` Helm chart doesn't stop this. Its controls decide which hosts a sandbox can reach, and they don't limit what the sandbox sends to those hosts. Closing the route takes a proxy outside each sandbox that forwards only that session's API calls, with all other routes to the API blocked.